**Administrative scripts and trusted addresses**

A script that calls the Admin API or the Compliance API with a key covering only one organization has to run from an address that the organization permits, or its requests are denied. The rule is the same whether the organization is on Claude Platform or Claude Enterprise. It applies when the organization uses the IP allowlist, Anthropic's beta feature for restricting access to specific IP ranges.